**URLs that get a 400 when validating a plugin marketplace repository**

Five kinds of URL are rejected with a 400 by `POST /v1/organizations/plugin_marketplaces/validate_repository` in the Claude Enterprise Plugins API: one with embedded credentials, one on a host other than github.com or a scheme other than `https://`, one whose port is neither 443 nor 80, one over 2,048 characters, and one that doesn't name exactly `owner/repo` (ending in `.git` or `/` is fine). A private or missing repository is reported in the response instead. These rules apply to the required `repository_url` parameter of Validate Plugin Marketplace Repository.